Suppose an application has 200 deferred tools, and Claude found two of them through the Claude API's tool search tool on the first turn. The second request still carries all 200 definitions and the search tool's own entry:

```json
{
  "type": "tool_search_tool_regex_20251119",
  "name": "tool_search_tool_regex"
}
```

Deferral, set with `defer_loading: true`, decides what enters Claude's context window and has no effect on what the application transmits. Continuing the conversation means resending the same `tools` array that the previous request used.